**Briefing: the Profound plugin in the Claude marketplace**

Profound is a plugin listed in the Claude marketplace on claude.com, at claude.com/marketplace/plugins/profound. Its tagline reads "Pull Profound Visibility, Citation, & AI Bot Visit Data," and the listing carries an "Add to Claude" link.

*Data it reaches.* The listing says the plugin gives a user access to all of their Profound data directly from Claude. It groups that data into three kinds:

- visibility data
- citation data
- AI bot traffic, which the tagline calls AI bot visit data

*What it is meant for.* Beyond retrieving data, the listing presents the plugin as a basis for building things on top of it. In the listing's words, a user can "Build automated reports, alerts, and other workflows to power your marketing data." Reports and alerts are the two named examples, and "other workflows" leaves the category open.

*Tools.* The Profound listing names two tools:

- `search_docs`
- `execute`

The listing gives these two names and does not describe what each tool does.

*Summary of the claims.* Everything above is the listing's own description of the plugin: Profound's visibility, citation and AI bot traffic data reachable from inside Claude, automated marketing reports and alerts built on that data, and a tool set consisting of `search_docs` and `execute`.